**Q: On the smart reports Manage access screen in Claude Enterprise, I added someone and hit Close, and it asked "Close without saving?" I thought everything there saved automatically.**

Changes on that screen do save the moment you make them, and each one shows "Saved." The exception is a newly added person: picking a name saves nothing until you also choose a scope, which is the set of groups, departments, or cost centers they can run smart reports on.

The "Close without saving?" prompt appears in two situations. Either someone on the list still has no scope, or their most recent change couldn't be saved. In both cases the screen explains that their access isn't saved. Pick values under **Can run reports on** and look for "Saved" before closing.